**I'm new to this. I assumed GitHub just hands every job an identity token, so where do I find the one for Claude's Workload Identity Federation?**

GitHub issues the OpenID Connect (OIDC) token only to jobs that ask for it. Grant the permission in your GitHub Actions workflow first:

```yaml
permissions:
  id-token: write
  contents: read
```

Then add a step ahead of the script that calls the Claude API. It requests the token with the audience `https://api.anthropic.com` and saves it at the path held in the job's `ANTHROPIC_IDENTITY_TOKEN_FILE` variable:

```yaml
- name: Fetch GitHub OIDC token
  run: |
    curl -sS -H "Authorization: Bearer $ACTIONS_ID_TOKEN_REQUEST_TOKEN" \
      "$ACTIONS_ID_TOKEN_REQUEST_URL&audience=https://api.anthropic.com" \
      | jq -r .value > "$ANTHROPIC_IDENTITY_TOKEN_FILE"
```

The runner supplies both `ACTIONS_ID_TOKEN_REQUEST_*` variables, and `jq -r .value` pulls the JWT out of the response.